**Tessera AI: an overview**

Tessera AI is a product powered by Claude. It appears among the agents and products on the Claude Marketplace under the heading "AI Enterprise Transformation". Its listing presents it as a single AI platform that maps a company's entire digital estate in order to de-risk end-to-end enterprise transformation. The digital estate here means the code, configuration and data that a company's business systems contain.

The listing starts from a diagnosis: "Most ERP and data transformations stall because no one fully understands the systems being changed." ERP stands for enterprise resource planning, a category of core business software. On this argument, the obstacle to a transformation is missing knowledge about the systems in place.

Tessera's answer is to begin with a map. The product provides one living map that covers four kinds of material: code, configuration, master data and transactions. That map spans SAP, Oracle, Workday and more, so several systems appear in one view.

Mapping is only the first stage. According to Tessera, its AI agents chart the code, configuration and data throughout the estate and then go on to plan the migration and execute it. The listing describes this as work that usually takes large teams years. Tessera claims two results for IT leaders: shorter modernization timelines and less risk to core operations. Both are the vendor's own claims about its product.